**Mid-conversation effort changes and the prompt cache**

Changing effort mid-conversation in the Claude Messages API means running later turns at a different level of token spend, and the two available methods differ in what they do to the prompt cache. A per-message change preserves the cache, provided the model supports that method; Claude Sonnet 5.5 does on supported platforms, though with `between_tools` thinking a different level returns a 400 error. Sending a different top-level `output_config.effort` on the next request can invalidate the cache partly or entirely.